The Permission rules dialog was added to the Claude Code extension for VS Code in version 2.1.269 on September 11, 2026. It listed permission rules and let a user add or remove them in user, project, and local settings. Some rules were outside its editing reach: those set by a startup option, those that are session-only, and managed rules all stayed read-only.